A game studio keeps level sketches, pitch decks and balance tables that Claude produced in conversations. The tools lead is listing which of them the studio's own key protects, and he also finds older mockups made at claude.ai/design.

On Claude Enterprise, a customer-managed encryption key (CMEK) encrypts artifact content, both in conversations and in the **Artifacts** tab. The covered types include Claude Design, Claude Slides, Claude Docs, Claude Data, Claude Motion, Claude Sheets, Claude Whiteboards and design systems, the last of which are in beta.

The older mockups need a separate line in his list. They come from the standalone Claude Design app, which is retired, and its data might not be encrypted under the studio's key. Claude Design content in conversations or the **Artifacts** tab is under that key, so he sorts design work by where it was made.